**Q: My understanding is that sending my own metrics to Datadog takes just the API key, with no application key. Have I got that right?**

Yes. According to the endpoint reference in the `datadog-api` skill, part of the datadog plugin in Anthropic's claude-tag-plugins repository, custom metrics are submitted with `POST /api/v1/series`, and the only key it needs is `DD-API-KEY`. That makes it an exception, since nearly all endpoints in that reference also require `DD-APPLICATION-KEY`. The body has this shape:

```
{"series":[{"metric":"x","points":[[ts,val]],"type":"gauge","tags":[...]}]}
```

Each entry in `series` carries a `metric` name, `points` as timestamp and value pairs, a `type` such as `gauge`, and `tags`. Because the request has a body, it also sends `Content-Type: application/json`.